**Pre-approved tools that do and do not raise the classification**

A Plugin skill that pre-approves nothing, or pre-approves only `AskUserQuestion`, `TodoWrite` and `ToolSearch`, does not trigger the `privileged` label on that basis in the Plugins API. Pre-approving anything else in a skill, command or other Markdown file does, provided the version is not already `remote`. The API checks the frontmatter key `allowed-tools` and reports the result in the Plugin's `reach` field. It is available to Claude Enterprise organizations only, without support for Claude Console organizations or those with HIPAA readiness enabled.